Thread scoping is the rule that decides which live previews a Claude Managed Agents connection receives. Live previews are text fragments sent during generation, and a connection gets them only for the thread it is reading. On the session-level stream that means the primary thread. A child thread's previews go to that child's own stream and are never cross-posted to the session-level one. Following a subagent's text live means opening its thread stream, `GET /v1/sessions/{sid}/threads/{tid}/stream`, and running a separate accumulator instance for each connection.